Losing every version of an Agent Skill takes just one request once a Claude API integration stops sending the `skills-2025-10-02` header. An admin tool whose delete button was harmless for Skills that still had versions, because the beta answered with a 400 error, no longer gets that refusal. Its developers should review each delete call during migration and write their own safeguard where they counted on the error. The calls to look for are SDK deletes through `client.skills` or `client.beta.skills` and direct requests to `DELETE /v1/skills/{skill_id}`.